# Code Review: Moving a File Cleanup Script to Claude Platform on AWS

A teammate is adapting a shell script that calls Delete File, the Files API endpoint in the Claude API's beta reference. The submitted change swaps only the host:

```bash
curl https://aws-external-anthropic.$AWS_REGION.api.aws/v1/files/$FILE_ID \
    -X DELETE \
    -H 'anthropic-version: 2026-10-21' \
    -H "Authorization: Bearer $ANTHROPIC_API_KEY"
```

**Comment 1: credentials.** The bearer header with an API key belongs to the request for `api.anthropic.com`. The documented request for Claude Platform on AWS is signed with AWS SigV4 (Signature Version 4). It uses `--aws-sigv4`, passes the access key ID and secret through `--user`, and sends the session token in `x-amz-security-token`.

**Comment 2: workspace.** Delete File defines three optional headers: the string `anthropic-version`, the array `anthropic-beta` holding AnthropicBeta values, and the string `anthropic-workspace-id`. The AWS example includes the workspace header, so add it here. The suggested replacement is:

```bash
curl https://aws-external-anthropic.$AWS_REGION.api.aws/v1/files/$FILE_ID \
    -X DELETE \
    -H 'anthropic-version: 2026-10-21' \
    --aws-sigv4 "aws:amz:$AWS_REGION:aws-external-anthropic" \
    --user "$AWS_ACCESS_KEY_ID:$AWS_SECRET_ACCESS_KEY" \
    -H "x-amz-security-token: $AWS_SESSION_TOKEN" \
    -H "anthropic-workspace-id: $ANTHROPIC_AWS_WORKSPACE_ID"
```

`$AWS_REGION` now occurs twice, once in the host name and once in the signing string.

**Comment 3: failure reporting.** The command does nothing with an error response. When a deletion fails with one of the endpoint's specific codes, for instance `organization_on_hold` or `cmek_key_disabled`, that code sits in the response body at `error.details.error_code`. Both of those codes arrive with HTTP status 400, so the script should record that field as well as the status.